Tomás can afford to test only a few genes and wants Claude to think about which ones, without copying his routine. The Claude Academy course AI Fluency for Scientists (beta) shows an outcome-style prompt, one that describes the result wanted instead of the procedure:

```
I'm planning a focused genetic screen to learn what controls primary cilia formation in human cells. The screen is expensive, so I can only test 15 genes. It will be a success if the genes turn out to matter and at least some of them are new to the field.

Choose the 15 genes however you think best. Give me a table with a one-line reason for each, and tell me how you went about it.
```

The prompt gives a goal, a constraint and a definition of success. It leaves the method to Claude and asks for an explanation. Tomás can reuse those parts for his own topic.